**I added a credential through the Claude Tag API, got a 503, retried, and now it says `credential_already_exists`. Didn't the first call fail?**

It returned an error, but the credential was stored. A `503` from the Claude Tag API (a beta for Claude Enterprise organizations) doesn't tell you whether a change was saved.

For a request that adds a credential, the resend reveals it: if the first attempt was stored, you get `credential_already_exists`. Adding a domain entry works the same way, with `domain_already_exists`.

Channel setup has similar ambiguity. A `503` on a setup request carries no error code, and the Slack channel might already be set up when you receive it.